**Q: I maintain an MCP client. `x-mcp-header` is optional, so can I skip implementing it?**

It is optional only for servers. `x-mcp-header` is a property that a Model Context Protocol server places on a tool parameter's schema to have that parameter's value copied into an HTTP header. SEP-2243 (created 2026-02-04, status Final) leaves servers free to use it or not, but says clients MUST support it. When a tool definition includes these annotations, a conforming client MUST mirror the designated parameter values into HTTP headers.

The exception concerns transport. A client that uses something other than Streamable HTTP, such as stdio, MAY ignore the annotations entirely. SEP-2243 doesn't reflect protocol changes made after it was finalized, so confirm against the current MCP specification.